One line can document a project's authentication setup in CLAUDE.md: "Auth: JWT with HS256, tokens in `Authorization: Bearer <token>` header." It gives the token type (JWT, short for JSON Web Token), the algorithm and the header, without a paragraph on what such tokens are. The contrast between that line and a long background explanation is how the CLAUDE.md Update Guidelines, used by the claude-md-improver skill in Anthropic's claude-plugins-official repository, show why verbose explanations should be left out.